**Finding out why a role listing failed**

Two specific failures of `GET /v1/organizations/rbac_roles` share HTTP status 400, so the status alone does not tell them apart. One is `organization_type_not_supported` and the other is `parent_organization_required`. A client of the Claude API distinguishes them by reading the response body at `error.details.error_code`. Error handling for List RBAC Roles, which is available only to Claude Enterprise organizations, should also cover the API's general HTTP errors, since those can occur as well.